**I set `max_wait_seconds` to 600 on the wait tool, so Anthropic's servers cut the wait off after ten minutes, correct?**

No. The Claude API passes that number along to Claude, but nothing on the API side enforces it. Your application has to keep the timer and end the wait itself.

The entry in `tools` looks like this:

```json
{ "type": "wait_20261101", "name": "wait", "max_wait_seconds": 600 }
```

The wait tool belongs to async tools, where a slow custom tool call gets an immediate "still running" result and its output comes later. On models that support async tools, it gives Claude a way to wait for that output. Without the tool, Claude would have only two options: check on the work over and over, or end its turn with nothing to say.